# Code Review: A Shell Script That Looks Up an API Key

The script under review calls the Retrieve API Key endpoint of Anthropic's Admin API and extracts values with `jq`:

```bash
KEY=$(curl https://api.anthropic.com/v1/organizations/api_keys/$API_KEY_ID \
    -H 'anthropic-version: 2026-10-21' \
    -H "Authorization: Bearer $ANTHROPIC_API_KEY")

CREATOR=$(echo "$KEY" | jq -r '.created_by')
PRINCIPAL=$(echo "$KEY" | jq -r '.principal.id')
USABLE_KEY=$(echo "$KEY" | jq -r '.partial_key_hint')
```

**The request.** The curl call is correct: the key's ID goes in the URL, `anthropic-version` is set to `2026-10-21`, and the credential travels as a Bearer token. Please add a comment saying that `ANTHROPIC_API_KEY` must contain an Admin API key, because this endpoint requires one.

**`CREATOR`.** In the example response, `created_by` is an object, `{"id": "user_01WxYzAbCdEfGhJkMnPqRsTu", "type": "user"}`. Reading `.created_by` captures that whole object. Read `.created_by.id` to get the identifier.

**`PRINCIPAL`.** The example `principal` looks like `{"type": "user_actor", "user_id": "user_01WxYzAbCdEfGhJkMnPqRsTu"}`. It has no `id` field, and the identifier is under `user_id`.

**`USABLE_KEY`.** This name is misleading. Retrieve API Key never returns a key's secret value, and `partial_key_hint` is only a fragment such as `sk-ant-api03-R2D...igAA`. Rename the variable so nobody treats it as a credential.

The revised lines:

```bash
CREATOR=$(echo "$KEY" | jq -r '.created_by.id')
PRINCIPAL=$(echo "$KEY" | jq -r '.principal.user_id')
KEY_HINT=$(echo "$KEY" | jq -r '.partial_key_hint')
```